# Worked example: splitting self-hosted Claude Managed Agents by trust level

A platform team runs self-hosted Claude Managed Agents, where it operates the server, the database, and the workers that run agent tools in sandboxes. It has two workloads: agents that work on trusted internal code, and agents that run untrusted code.

The first plan is one deployment with two environments. That plan fails, because a deployment serves one tenant at one trust level and its environments don't keep levels apart. The server API key would reach both environments, and each caller with a role could run sessions in both, using whatever network and files the workers there can reach.

The team builds two deployments instead, the same way it would for two tenants. Each gets its own database, server API key, and workers. Both use single sign-on, a secret manager, and a model gateway, so the split continues in those services.

| Item | Trusted deployment | Untrusted deployment |
| --- | --- | --- |
| Single sign-on `audiences` | Entries listed only here | Different entries, listed only here |
| Roles | Only callers allowed at this level | Only callers allowed at this level |
| `default_role` | Not set | Not set |
| `x-tenant-id` under `inference.headers` | `trusted` | `untrusted` |
| Secret manager | Its secrets kept apart | Its secrets kept apart |

Because no `audiences` entry appears in both deployments, each one refuses tokens meant for the other. The header lets the model gateway, which passes model calls on to a provider, tell the two deployments apart. The name `x-tenant-id` is one possible header, and the values `trusted` and `untrusted` are the team's own choices. What matters is that each deployment has its own value.